The founder of a small software startup has no recruiter on staff. He has just finished writing a job description for a first sales lead, and he has no candidates in mind and no list to work from. He wants to know who is out there.

In the Lusha Talent Sourcing plugin for Claude, the skill named `source-movable-talent` covers this starting point. Its job, in the words of the marketplace listing, is to "Source talent for an open position." The listing says to use it when the user describes a position they are hiring for, pastes a job description, or asks who is out there or available for a role.

That gives him several ways to begin. He can paste the job description he wrote, describe the sales lead position in his own words, or ask, "Who is available for a role like this?"